**Interview problem: is the top-level `usage` enough to price this request?**

*Prompt for the candidate.* A service calls `claude-fable-5` on the Claude API with server-side fallback, the beta feature (header `server-side-fallback-2026-07-01`) that retries a refused request on another model. The response includes these top-level counts:

```json
{
  "usage": {
    "input_tokens": 412,
    "output_tokens": 264
  }
}
```

The `iterations` array inside `usage` has been hidden. Can you price the request?

*A weak answer* multiplies 412 and 264 by the prices of `claude-fable-5`. That assumes the requested model answered and that no other attempt ran.

*A strong answer* says no and asks for `usage.iterations`. The top-level figures cover only the attempt that produced the returned message. They never combine tokens across models, so other attempts are invisible at that level.

*Reveal the array.* It has two entries. The first has `"type": "message"` and the model `claude-fable-5`, with 535 input tokens and 0 output tokens: the declined attempt. The second has `"type": "fallback_message"` and names the model that answered, with 412 input and 264 output tokens. The top-level numbers came from this second entry and should be priced at that model's rates.

*Follow-up: are the 535 tokens charged?* The candidate should reason from timing. This attempt declined before any output, and such declines are billed only in the billed categories, so the answer depends on the decline's category, given by `trigger.category` on the `fallback` block after the attempt. Had the attempt declined partway through its output, it would be billed regardless of category.